An engineer who builds a prototype with Messages API calls and later turns it into a Managed Agents deployment needs a platform where Claude can search the web in both products. Three platforms meet that need, on all models. They are Claude Platform on AWS, Claude Models on Google Cloud (Anthropic managed), and the Claude API. The Google Cloud qualifier matters, since the Google managed offering is a separate case limited to the basic version in the Messages API. The capability in question is the web search tool.